# Worked example: a pair-programming assistant on Claude Fable 5.2

A developer sits in an editor and watches an assistant built on Claude Fable 5.2 refactor a module. The model sometimes makes its first tool call without announcing it and then writes little during long runs of calls. A human is directly in the loop here, which is the setting the following system prompt text is meant for:

```text
Before you start, say in a line what you're about to do; brief updates while you work help the user follow along. Close with a short recap that stands on its own (what you found, what you did, and what's next), so a reader who only sees the last message has the full picture.
```

The team ships it to new conversations only and budgets for it. In Anthropic's coding tests, it produced a message ahead of the first tool call in every run and raised output tokens per task by roughly 20 percent.

For more updates in the middle of a turn, the team adds a second mechanism, since its platform supports mid-conversation system messages. With `thinking.display` at `"summarized"`, the tool loop tallies consecutive steps that show neither a `text` block nor a `thinking` block with text. The setting `"updates"` (beta) would also work, but `"omitted"` would not, because it empties every `thinking` block.

Once several silent steps pass, the loop appends "The user hasn't heard from you in a while: say in a few words what you're doing, then continue." after the newest tool results. It goes in as a turn-scoped system message with `clear_at: "next_user_message"` (beta, `mid-conversation-system-clear-at-2026-08-21` header). Every reminder remains in `messages` afterward, because removing or rewording one invalidates the thinking blocks that follow.

Even with both mechanisms, several tool calls can pass between updates.